There is no need to resend a Slack channel's whole configuration to alter one aspect of Claude's behavior there. Settings missing from the request stay as they were, so a one-entry `settings` dictionary is a complete request. Turning Claude off in Python looks like this:

```python
client = anthropic.Anthropic()

channel = client.beta.organization.claude_tag.slack_channels.update(
    "slch_011CZkZmRt4vNq8sHbYw2KdX",
    settings={"enabled": False},
)
```

C# and Go name the field `Enabled`. The first argument is the channel's `slch_` ID, and the method is `slack_channels.update` in the Claude Tag API, a Claude Enterprise-only beta.